The `tools` array on a Claude Managed Agents (beta) agent accepts up to 256 entries. One kind of entry is the toolset `agent_toolset_20260401`, which is configured at two levels. `default_config` sets the default, shown here with a `permission_policy` of type `auto`. `configs` addresses individual tools by `name` and can switch them off:

```json
"tools": [
  {
    "type": "agent_toolset_20260401",
    "default_config": { "permission_policy": { "type": "auto" } },
    "configs": [
      { "name": "web_fetch", "enabled": false },
      { "name": "web_search", "enabled": false }
    ]
  }
]
```